`RequestOptions::with(maxRetries: ...)` sets how many times the Anthropic PHP SDK retries a failed Claude API request. Given to the client, it becomes the default for all requests, and a value of 0 disables retries. Given to one call, it applies to that request.

```php
use Anthropic\Messages\Model;
use Anthropic\RequestOptions;

// Default for all requests: no retries
$client = new Client(requestOptions: RequestOptions::with(maxRetries: 0));

// This request: 5 retries
$result = $client->messages->create(
    maxTokens: 1024,
    messages: [['role' => 'user', 'content' => 'Hello, Claude']],
    model: Model::CLAUDE_OPUS_5_6,
    requestOptions: RequestOptions::with(maxRetries: 5),
);
```